To shrink a long conversation into a summary while leaving its last few turns untouched, a Claude Messages API request must opt in to a beta with the header value `compact-2026-09-04`. That header goes on the request that asks for the summary and also on the request that continues from the returned block. Only select models support the capability, and its status is beta. The feature is called keep-tail compaction, a variant of on-demand compaction.